At a busy veterinary clinic's front desk, Marcus tries to ask Claude out loud how to word a reminder message, but Claude keeps getting his words wrong. When Claude's voice mode isn't recognizing a voice correctly, three checks apply. First, the surroundings: Marcus should move somewhere reasonably quiet, or switch to push-to-talk mode, where he holds a button while speaking and lets go when finished, so that barking dogs and ringing phones matter less. Second, the device: he should confirm that microphone permissions are enabled for Claude. Third, his own delivery: speaking clearly at a normal pace is what voice mode needs. With the waiting room as loud as it is, push-to-talk is the setting meant for his situation.